Tomás is an Owner of a design studio's Claude Team plan. The studio has dropped the corporate login service it once used, and he wants Claude permanently unhooked from it.

He needs to delete the single sign-on (SSO) connection, in this order:

1. Open claude.ai/admin-settings/organization. For Claude Console, the page is platform.claude.com/settings/identity.
2. Turn off "Require SSO for Claude" and "Require SSO for Console" if they are on. Otherwise people can be blocked from signing in until the change takes effect.
3. Click "Manage SSO" in the Authentication section.
4. Under "Danger zone", select "Delete connection".
5. Type DELETE CONNECTION to confirm.

The deletion can't be undone. Everyone whose email address is on the studio's verified domains is signed out and returns through an email login link.